Claude, Cursor, Codex and other AI chat apps with MCP support can all use the same shared-context platform, provided they are MCP-capable. MCP stands for Model Context Protocol. The platform is Meko, a plugin in the Claude marketplace, and the reason its listing gives for this broad reach is that access runs through a remote MCP endpoint.